Two engineers at a ticketing company disagree: one writes Python, the other TypeScript, and neither knows where their new shopping assistant should run. The interview in `/scaffold-commerce-agent` (commerce-builder Claude Code plugin, repository anthropics/commerce-agents) covers both points. A Python project imports the commerce-agents packages, while any other language ports them; the default language is the repo's.

The agent can be its own service, a router in an existing app, serverless, or a scheduled job, and it runs on one of three paths: the Messages API runtime, the Agent SDK, or Managed Agents. On the Messages API path, the interview also asks how the app keeps a session today. If they skip the question, they get a separate service on the Messages API runtime over the reference's in-memory session store, with a TODO naming the app's own store.